**Ran `claude --init-only`. Blank terminal, back at the shell. Did my hooks even run?**

Quite possibly, since Claude Code's `--init-only` prints nothing to the terminal when it succeeds. To confirm, launch it again with a debug log:

```bash
claude --debug-file <path> --init-only
```

Replace `<path>` with the location where you want the log file written. Then open that file and look for the Setup and SessionStart hook entries. Both event names are worth checking, because `--init-only` runs `Setup` hooks as well as `SessionStart` hooks with the `startup` matcher before Claude Code exits without starting a conversation.